An approval gate is a point where a skill asks the owner before acting. The skill authoring reference in Anthropic's Small Business plugin places gates on five kinds of action: anything that sends (email, message, invoice, anything a third party sees), spends (orders, payments, ad budget), publishes (posts, listings, public content), deletes or overwrites something not recoverable, or commits (dates, prices, scope). Reading, computing, drafting and internal file creation are not gated.